**Reviewing a PR that only bumps `streamIdleTimeout`. Anything missing?**

*The change sets it to 15 minutes in our Node.js backend, which uses the Anthropic TypeScript SDK. Approve?*

Not yet. `streamIdleTimeout` is the SDK's limit on how long a started stream may go without data, 5 minutes by default. Node.js `fetch` has a separate 5-minute limit, and the SDK option leaves it untouched. The PR needs to raise that one as well, by passing an `Agent` from `undici` version 7 as the `dispatcher` in `fetchOptions`, with `bodyTimeout` set:

```typescript
import Anthropic from "@anthropic-ai/sdk";
import { Agent } from "undici"; // version 7

const client = new Anthropic({
  streamIdleTimeout: 15 * 60 * 1000,
  fetchOptions: { dispatcher: new Agent({ bodyTimeout: 15 * 60 * 1000 }) }
});
```

With both lines present, the SDK's limit and Node's limit are each 15 minutes.